**Q: Checking my understanding: for the Zoom Rooms background image library, adding, editing and removing each need a different scope action. Is that right?**

Yes. The Zoom plugin's granular OAuth scopes reference, in the anthropics/knowledge-work-plugins repository, gives the Zoom Rooms background image library four separate actions, where the action is the second part of the scope string. `read` covers get and list calls, `write` covers adding, `update` covers updating and `delete` covers deleting. The same four apply to library content and to library folders. For content, they look like this:

```
zoom_rooms:read:background_library_content:admin
zoom_rooms:write:background_library_content:admin
zoom_rooms:update:background_library_content:admin
zoom_rooms:delete:background_library_content:admin
```

Folders follow the same scheme with the resource `background_library_folder`.